**Local settings stop loading after adding skills in the Python Agent SDK**

If local settings stop taking effect after a Python Agent SDK app starts passing the `skills` option, the cause is an unset field on `ClaudeAgentOptions`. Setting `skills`, whether to `"all"` or to a list of names, narrows the default set of filesystem settings to user and project. The fix is to stop relying on the default and state the wanted sources, local included, in `setting_sources`, which accepts a `list[SettingSource]`.